At 3 a.m. a logistics company's SRE, Tomasz, is paged because the order service's throughput graph has dropped to zero. He has to decide whether to wake the whole team.

The checklist for the `incident-investigate` skill in Anthropic's claude-tag-oncall plugin calls this "Data gap vs real drop". A throughput or success metric that falls to zero can mean the service stopped. It can also mean only that the agent or exporter, the piece that ships the metric, stopped reporting.

The test is a second signal for the same service that is collected independently. The checklist names three candidates: load balancer request count, a downstream consumer's intake, and host-level CPU. If that second signal is flat-normal, the metrics pipeline is the suspect and the service is not. For Tomasz, a load balancer still showing its usual request count would point to the reporting path.